**Keeping a deployment Code-only**

To offer only Code in Claude Desktop on third-party platforms (3P), set `desktopHome` to `off`. Admins on the Enterprise Admin Console whose settings left only Code on get this done for them. A `false` value for `chatTabEnabled`, `chatAdvancedFileAnalysisEnabled`, or `coworkTabEnabled` does not keep chats and tasks off, and since December 17, 2026, Code-only configurations built on those keys are affected as well. The cause is the default that turns on Unified Claude, the single **Claude** tab for chats and tasks.